**Q: I never kill Claude Code, I always exit normally. So why does `claude doctor` report "Sandbox mask files left behind at write-deny paths"? I thought only killed sessions caused that.**

A killed session is one of two causes. Claude Code also leaves a mask file, the 0-byte read-only placeholder at a path the sandbox denies writes to, when a session exits while a sandboxed command is still running. A normal exit can therefore leave one behind.

The older wording may be the source of your impression: before v2.1.309 the warning read `Stale sandbox mask files left by a killed session`. The current text spells out both cases: "A session leaves one where it was killed, or where it exited while a sandboxed command was still running." The warning applies to Linux and WSL2 with sandboxing enabled and filesystem isolation on.